Kwame, a DevOps engineer, approved his team's remote tool server for Claude Code with a pattern that named the host but no port. Production worked, yet a second instance on the same host, listening on a non-standard port, was rejected.

In Claude Code's `allowedMcpServers` and `deniedMcpServers` lists, a `serverUrl` pattern without a port gets its port range from how the hostname is written. A fully spelled-out hostname matches only the scheme's default port: 443 for `https`, 80 for `http`. A hostname that contains a `*` matches every port.

```json
[
  { "serverUrl": "https://mcp.example.com/*" },
  { "serverUrl": "https://*.example.com/*" }
]
```

The first entry allows that MCP server on port 443 only, which is why Kwame's second instance failed. The second allows any subdomain of `example.com`, on any port, so it is much broader than the first.